Not every tool on a Model Context Protocol (MCP) server answers in text; one may take a screenshot and another may draw a chart. An application that calls Claude through the Messages API can get such images from tools on a remote server. The feature that makes this possible is the MCP connector, which is in beta on Claude Platform.